**Per-subscription ordering in poll, push and webhook modes**

Ordering per subscription in the Model Context Protocol Events extension (SEP-3415, created 2026-10-05) depends on the delivery mode. With poll (`events/poll`) and push (`events/stream`), events in a single subscription are delivered in the order the server produces them. With webhook (`events/subscribe`), order is best-effort only, since each event is retried independently and concurrent requests and retries can reorder arrivals. Clients that need ordering use the `timestamp` field. Across different subscriptions, no mode guarantees any order.